An engineer on a podcast transcription product suspects that Claude API responses hold data that her Go code never sees. She is considering a small proxy that records traffic so she can read what came back.

The Anthropic Go SDK already gives access to undocumented response properties. The method is to read the raw JSON, as a string, from the response struct itself. A response struct is the value a call returns, for example the `message` from `client.Messages.New()`.

```go
message, err := client.Messages.New(context.TODO(), anthropic.MessageNewParams{
	MaxTokens: 1024,
	Messages: []anthropic.MessageParam{
		anthropic.NewUserMessage(anthropic.NewTextBlock("Suggest an episode title.")),
	},
	Model: anthropic.ModelClaudeOpus5_6,
})
if err != nil {
	panic(err)
}
fmt.Println(message.RawJSON())
```

`message.RawJSON()` covers the entire response. For a single property, she calls `Raw()` on its entry under `message.JSON`, or under `message.JSON.ExtraFields` when the struct doesn't define that property.